Dmitri, a platform engineer, wants to know how much of his organization's Claude bill goes to fresh input, to output, and to writing and reading the cache. The `token_type` field of the legacy Claude Enterprise cost report, `GET /v1/organizations/analytics/cost_report`, gives that split. It is set only when the request includes `group_by[]=token_type` and the cost is of `cost_type=tokens`. In every other case it is null.

```bash
curl -G https://api.anthropic.com/v1/organizations/analytics/cost_report \
    -H "Authorization: Bearer $ANTHROPIC_API_KEY" \
    -d 'starting_at=2026-09-01T00:00:00Z' \
    -d 'group_by[]=token_type'
```

The five values are `uncached_input_tokens`, `output_tokens`, `cache_read_input_tokens`, `cache_creation.ephemeral_5m_input_tokens` and `cache_creation.ephemeral_1h_input_tokens`. Dmitri's organization must be on a Claude Enterprise plan, and his API key needs the `read:analytics` scope. If he were building a new integration, he would use `GET /v1/organizations/analytics/cost` in the Usage and Cost Analytics API.